# Worked example: following `/format plan.md` from keystroke to Claude

Claude Academy's Introduction to Model Context Protocol course includes an example command-line interface (CLI) for testing prompts, the message templates that a Model Context Protocol (MCP) server defines. This trace follows one request through it.

**The user types a slash.** After `/`, the CLI shows the server's available prompts as commands. One of them is "format".

**The user picks a document.** Selecting "format" leads the CLI to ask for a choice among the available documents: `deposition.md`, `report.pdf`, `financials.docx`, `outlook.pdf`, `plan.md` and `spec.txt`. With `plan.md` chosen, the input reads:

```
/format plan.md
```

**The choice becomes an argument.** MCP clients send prompt arguments as a dictionary. For a prompt such as `format_document`, which expects a parameter named `doc_id`, the dictionary is:

```python
{"doc_id": "plan.md"}
```

**The server fills in the template.** Arguments that a client provides are handed to the server's prompt function as keyword arguments. In Python terms, the function receives `doc_id="plan.md"`, and this is how the variable gets interpolated into the prompt text.

**The complete prompt goes to Claude.** Once the document is selected, the CLI sends the finished prompt. It carries two things: the formatting instructions and the document ID. The ID identifies the document, and Claude then uses the available tools to fetch the content and process it.

Had the user chosen `spec.txt`, the same formatting instructions would have gone out with a different document ID.